**Organizations that accept legal terms for every connector**

Where a Claude Enterprise organization has to accept legal terms whenever it enables a connector, an Admin API key cannot do the enabling, because acceptance takes a signed-in owner. The owner enables the connector in claude.ai instead, and the members' Connector Request is approved as a result. While the organization has no Connector for the listing, `POST /v1/organizations/connector_requests/{directory_connector_id}/approve` responds with HTTP 400 and error code `legal_attestation_required`. The call is part of the beta Connectors API, which Claude Platform (Claude Console) organizations and those with HIPAA readiness enabled cannot use.